**Mixing code and environment settings for Claude API tracing in Java**

Some tracing choices are made in code and others come from the environment. A client of the Anthropic Java SDK can honor both when its custom OpenTelemetry options are derived from the ones that `fromEnv()` read. The same idea applies to the nested `traces()` options, which have their own builder. The starting object is `OpenTelemetryOptions.fromEnv()`, and `.toBuilder()` opens it for edits before it goes to `.openTelemetry(...)`.

```java
var envOptions = OpenTelemetryOptions.fromEnv();
var options = envOptions.toBuilder()
    .traces(envOptions.traces().toBuilder()
        .contentMode(OpenTelemetryContentMode.CONTENT)
        .build())
    .build();
var client = AnthropicOkHttpClient.builder().fromEnv().openTelemetry(options).build();
```